# How to Handle an ELA Lesson Shared by URL

These steps follow the English language arts (ELA) reference of the `k12-lesson-differentiation` skill in Anthropic's k12-teacher-skills repository. They describe what the skill instructs Claude to do when a teacher links a lesson, the case it labels Scenario B2.

1. **Fetch first.** Retrieve the URL and read the content before doing anything else.

2. **Report failures openly.** When the fetch fails or what comes back is unusable, say so clearly and ask the teacher to paste the lesson text or upload the file. Silently inventing a lesson is forbidden. An uploaded file that proves unreadable gets similar treatment, with a request to re-share it.

3. **Confirm the essentials.** Check the same items as for an uploaded lesson: grade level, ELA strand (reading, writing, or combined), standard, learning objective, lesson structure and the text or texts used.

4. **Keep going.** A successful fetch finishes Step 1 of the skill's process and nothing more. Step 2, "Ground in standards," still has to happen. The reference treats omitting Step 2 after a URL fetch as the same critical failure as omitting it for an uploaded lesson.

5. **Ground the lesson in standards.** If the Learning Commons Knowledge Graph, a Claude connector that provides academic standards, is connected, use the ELA portion of `references/learning-commons-kg.md`. If it is not connected, work from best knowledge and put the disclaimer footer on the teacher plan.

6. **Use the state's codes.** Where Step 0 has established the teacher's state, all output should carry that state's ELA framework codes, and the jurisdiction should be passed in the Knowledge Graph call.